**What the request body needs when creating an RBAC Group**

A label between 1 and 255 characters long is all that goes into the request body when a Claude Enterprise organization creates an RBAC Group through the Claude API. An empty string is below the minimum, and 256 characters is above the maximum. The label travels in the string parameter `name`, and `POST /v1/organizations/rbac_groups` has no other body parameter. Only Claude Enterprise organizations have this API.

```json
{"name": "Engineering"}
```